A data engineer adds a rule to stop a sandboxed script from reading the contents of a data directory. Out of habit he ends the wildcard with a slash, and Anthropic Sandbox Runtime (srt) refuses the configuration before anything runs.

In srt, a deny glob (a wildcard path pattern in a deny rule) must not end in a separator. The separator becomes part of the compiled pattern, so the pattern can match no path. `denyRead`, `denyWrite` and a credential file with `mode: "deny"` all reject such an entry at config validation.

He has two fixes. He can drop the trailing slash and write `/data/*`, or he can add a `**` segment to match at any depth.

```json
{
  "filesystem": {
    "denyRead": ["/data/*"]
  }
}
```